**Q: New to Microsoft Foundry and about to create deployments. What should I type as the model ID to get the quicker versions of the Claude models?**

Take the regular model ID and add `-fast` to the end. That gives you the fast mode model, which runs the same Claude model with up to 2.5x higher output tokens per second at premium pricing. Foundry has three of them:

* Claude Mythos 5.2: `claude-mythos-5-2-fast`
* Claude Opus 5.5: `claude-opus-5-5-fast`
* Claude Fable 5.2: `claude-fable-5-2-fast`

Once a deployment of one of these exists, send your requests to it and leave the `speed` parameter out, because on Foundry the deployment determines the speed. These IDs belong to Foundry; on the Claude API you use the regular ID and set `speed: "fast"`.